`items.config.cloud.packages` is the package manager configuration of a cloud environment in the `anthropic_beta_environments` data source of the Anthropic Terraform provider. It lists packages to install in six attributes, each a List of String: `apt` for Ubuntu/Debian, `cargo` for Rust, `gem` for Ruby, `go` for Go, `npm` for Node.js and `pip` for Python. It also has a `type` string whose only available value is "packages".